**`medium` as a step-down target on Claude Fable 5.1**

`medium`, the effort level just under the default `high`, lets Claude Fable 5.1 produce results roughly on par with Claude Fable 5 while costing less. The newer model's capability gains appear across effort levels and are largest at the higher settings. Stepping down to `medium`, or further to `low`, makes sense only where your evals show that quality holds.